**Q: I heard that someone at the Epilepsy Foundation wrote a whole grant application in one day using Claude. True?**

Yes, by his own account. David-Alexandre Jost, the Foundation's Chief Technology and Innovations Officer, said he put together a submission for the AWS Imagine grant in a single day. The subject was Sage, the Foundation's AI epilepsy assistant. Jost had been using Claude daily for about six months, and he said that by then it already had the context of how he works around Sage, including how he talks about the technical pieces and how he thinks about strategy. In his words to Anthropic: "Without Claude, I would have likely had to spend 4x as much time on this grant."